`cache_read_input_tokens`, a field of the `usage` object in a Claude API response, shows whether speculative prompt caching (warming the cache while the user types) produced a hit. In the Claude Cookbook demo published May 15, 2025, whose code sets the model to `claude-sonnet-5-5`, the request on a warm cache reported 151,629 cache read input tokens and 0 `cache_creation_input_tokens`. The standard, unwarmed request reported 0 read and 151,629 created. With the Python SDK, given a final `response`:

```python
print(getattr(response.usage, "cache_read_input_tokens", "---"))
print(getattr(response.usage, "cache_creation_input_tokens", "---"))
```